A site reliability engineer wants a health check that reacts quickly during an outage but does not redo all its work every few minutes on a calm afternoon. The fictional `weather-week.md` example in Anthropic's anthropics/oncall-kit repository shows one arrangement. Its weather routine, a recurring status job for a made-up web shop's checkout, fires every 10 minutes. A cadence guard then decides whether that firing becomes a full cycle. The guard targets a gap of 60 minutes when things are quiet and 20 minutes while an incident is open. If the last full cycle is more recent than the target, the routine exits early:

```
Tue 13:40  cadence guard: quiet, target 60m, last full cycle 30m ago · early-exit
```

Once incident INC-371 is declared in the example, the log notes that the target gap is now 20m while it stays open.